**Q: I'm on the Max plan and had been using Sonnet 4.5 in Claude Code. After updating to 2.1.69 I found myself on Sonnet 4.6 without picking it. I assume the update moved me on its own?**

Your assumption is right. Claude Code 2.1.69 changed Sonnet 4.5 users on certain subscription plans to be automatically migrated to Sonnet 4.6. The plans named for this migration were Pro, Max and Team Premium, so a Max subscriber on Sonnet 4.5 was covered. Because the move was automatic, it happened without you selecting Sonnet 4.6.